**`Agents.List` and `Agents.Versions.List` in `client.Beta.Bedrock`**

`client.Beta.Bedrock.Agents.List` calls GET /v1/agents and takes `anthropic.BetaBedrockAgentListParams`. `client.Beta.Bedrock.Agents.Versions.List` calls GET /v1/agents/{agent_id}/versions, so it needs an `agentID` ahead of its `anthropic.BetaBedrockAgentVersionListParams`. These two beta methods of the Anthropic Go SDK share a return type, the paginated `*pagination.PageCursor[anthropic.BetaManagedAgentsBedrockAgentListItem]`, plus an `error`.

```go
client.Beta.Bedrock.Agents.List(ctx context.Context, params anthropic.BetaBedrockAgentListParams) (*pagination.PageCursor[anthropic.BetaManagedAgentsBedrockAgentListItem], error)
client.Beta.Bedrock.Agents.Versions.List(ctx context.Context, agentID string, params anthropic.BetaBedrockAgentVersionListParams) (*pagination.PageCursor[anthropic.BetaManagedAgentsBedrockAgentListItem], error)
```